**Q: I'm new to MCP tasks. My operation sometimes finishes instantly. Do I have to report it as "working" for a moment before marking it done?**

You don't. Under SEP-1686 (Tasks), the Model Context Protocol proposal created 2025-10-20, a task tracks the execution state of a request, and every task MUST begin in the `submitted` status when it is created. From `submitted` it may move to `working`, `input_required`, `completed`, `failed`, `cancelled` or `unknown`. The receiver, which is the party executing the request, MAY move a task directly from `submitted` to `completed` if execution completes immediately. You can skip `working`, but the task still has to start in `submitted`. These rules describe the experimental tasks feature of the `2025-11-25` specification, for which SEP-1686 is preserved as a historical record.